**Someone at a department meeting mentioned "Understand My Classroom, Build Tomorrow." What does the teacher actually do in that one?**

"Understand My Classroom, Build Tomorrow" is an example workflow for Claude for Teachers, Anthropic's product that is free for verified US K-12 educators. In it, a high school teacher hands Claude a single folder holding scores, attendance and grouping notes, all of it data he already had. Claude uses the folder to build an understanding of his classroom and then plans differentiated lessons from that understanding, so that each group of students gets the work it needs. The results are a class report and a lesson, and the teacher decides what goes in front of students.